**Q: Data engineer here, not a biologist. Any reason for me to care about the Open Targets connector in Claude?**

Yes. Bioinformaticians, data engineers, machine learning engineers and R&D IT teams are all among the intended users of the Open Targets connector for Claude. The connector gives Claude access to the Open Targets Platform, which holds scored target-disease associations and related annotations, and it fits three kinds of technical work:

1. Integrating Open Targets data with proprietary datasets.
2. Building internal data platforms and solutions.
3. Training models on biological data.

Keep in mind that the connector's access to the Open Targets Platform GraphQL API is read-only, so it retrieves data from the Platform and does not write to it.